"Last time I looked, all I got was a little live panel of my tool," a freelance event planner tells a colleague, whose screen shows an entire app sitting next to a Claude conversation. He asks whether they are using different products.

They are seeing two stages of the same feature. Anthropic launched interactive connectors earlier in 2026 to bring a small live view of tools into Claude, and that is the panel the planner remembers. The update announced on November 10, 2026 extended interactive connectors so that the whole tool can open next to the conversation, where the connector supports it. The planner will see the newer features once his account is updated with the new Claude experience or his organization turns it on.